**crm-autopilot: placeholder for `hs_call_body`**

In its log-call example, the crm-autopilot skill from Anthropic's small-business plugin covers a calendar event that has no description. The `hs_call_body` property of the HubSpot call activity is then filled with a placeholder:

```
hs_call_body: "Meeting held; notes to be added."
```

The placeholder is surfaced to the user so that they know detail is missing. The example's closing report states it directly: "Call body is a placeholder — add your notes if you want them on the deal timeline."